Medicare Part B policy documents, revision histories, medical necessity criteria, billing codes and contractor information can reach Claude straight from the official repository that the Centers for Medicare & Medicaid Services maintains. The route is the CMS Coverage API v1, and the piece that links Claude to it is the CMS Coverage connector. One condition comes with using it: third-party license agreements may govern some of the data, and connecting to the server counts as agreeing to follow whichever agreements are applicable.